A fourth-grade teacher pastes in her fractions lesson and asks Claude, through Claude for Teachers, to adapt it for a mixed class. She never says how many levels she wants or who needs extra support. What should Claude do first?

Rule R8 (Scope and defaults) in the math reference file of the `k12-lesson-differentiation` skill, kept in the GitHub repository anthropics/k12-teacher-skills, covers this. When tier scope is not specified, Claude is told to ask ONE combined question:

> "I'll differentiate this into below / at / above grade-level tiers — are those the right three? And any specific learner needs I should know about? If not, I'll apply UDL defaults (sentence stems and vocabulary support across all tiers)."

That single message checks the tier structure, invites learner needs, and tells her what happens if she has none to report: sentence stems and vocabulary support on every tier.